**Our style guide bans wildcard match arms. Do we need an exception for Claude's `ContentBlock` enum?**

You do. In the Claude API Rust SDK (the `anthropic` crate, in beta), every `match` on `ContentBlock` requires a catch-all arm. The reason is that the API can add variants, so the set you handle today isn't guaranteed to be complete later. An empty arm is enough:

```rust
for block in &message.content {
    match block {
        ContentBlock::Text(block) => println!("{}", block.text),
        ContentBlock::Thinking(block) => println!("Thinking: {}", block.thinking),
        _ => {} // the API can add variants
    }
}
```

The rule applies however many variants you name explicitly. A short comment on the arm tells reviewers why the wildcard is there.